A classroom tutoring app might see heavy Claude API use during lessons and silence in between. When the silence outlasts the prompt cache's time to live, the cached prefix expires and the next burst begins cold. The developer can bridge those gaps by sending a `max_tokens: 0` request on a schedule set slightly shorter than the TTL, which is 5 minutes for the default cache. If that cadence is too frequent, the alternative is a longer-lived entry with fewer re-warms, set through `ttl: "1h"`.